**Q: Some of the customers on our promptable Claude offering don't qualify for Enterprise Frontier Safeguards. Do we have to drop them?**

You can keep them. The eligibility rule limits who a promptable offering can serve with Enterprise Frontier Safeguards (EFS), and it leaves room to serve everyone else another way. End customers, meaning your own customers, who aren't eligible for EFS can still be served with standard data retention and human review, as described in [Covered models](https://support.claude.com/en/articles/15425695-covered-models). One promptable offering can therefore have two groups. End customers who were eligible when you first served them can get EFS, and the offering's other end customers are served with standard data retention and human review.